# Design note: a bucket inventory for Claude on Google Cloud's Agent Platform

**Goal.** Show, per region, which of our Cloud Storage buckets a Google Cloud project has configured and which it has retired. The data comes from the `storage` field returned by the Claude API's beta endpoint Get Google-Managed Project Data Controls.

**Scope label.** `storage` is the customer-owned storage control. The inventory header should state what it covers: the project's requests that name no user profile, plus those naming a user profile without its own bucket for the project.

**Two shapes.** With type `disabled`, the control is off and has no buckets. With type `enabled`, at least one region has a bucket and a `buckets` map is present, keyed by region code. Regions without a bucket are simply missing from the map, so rows come from iterating over it.

**Columns for configured buckets.** Use `bucket_name` and `project_number` to identify a row. The other three columns may be blank:

| Field | Meaning | `null` when |
|---|---|---|
| `location` | Location as Cloud Storage reports it | The region has not confirmed the bucket |
| `project_id` | ID of the project holding the bucket | The region has not confirmed the bucket |
| `kms_key_name` | Cloud KMS key that encrypts objects by default | Unconfirmed, or the bucket has no default key |

A blank `kms_key_name` is therefore ambiguous by itself.

**Retired panel.** Render `retired_buckets` for both shapes, since a disabled control lists them as well. Each entry has `bucket_name`, `project_number`, `region` and `expires_at`, already sorted earliest `expires_at` first. The encryption key control, `cmek`, has a matching `retired_keys` list with `external_key_id`, `region` and `expires_at`, so one component can serve both.